A marketing agency's admin is hooking three tools up to Claude Tag. The email platform wants a token in a header, an older asset server wants a username and password, and a survey tool wants its key in the URL.

Each tool gets a custom connector, Claude Tag's form for HTTP APIs outside its connector list, with a different **Credential type**:

* **Bearer** sends an API key or token as `Authorization: Bearer <token>`. It fits most SaaS REST APIs, including the email platform here.
* **Basic** uses HTTP Basic authentication, `Authorization: Basic <base64(user:password)>`, which matches the asset server.
* **Body parameter** is for a token the API expects in the request body or query string instead of a header, as the survey tool does.